To see which OIDC identity providers a Claude Platform organization has registered for Workload Identity Federation, loop over its federation issuers. To retire one, pass its `fdis_` ID to the Admin API's archive operation, whose response is the issuer including `archived_at`. A Python SDK client with `org:admin` access does this through `list` and `archive` on `client.organization.federation.issuers`:

```python
client = anthropic.Anthropic()

issuers = client.organization.federation.issuers.list(limit=20)
for issuer in issuers:
    print(issuer.id)

issuer = client.organization.federation.issuers.archive(
    "fdis_01ABCDEFabcdef0123456789XY"
)
print(issuer.archived_at)
```